**Create Workspace URL on Google Cloud (Anthropic managed)**

Create Workspace is the Claude API operation `POST /v1/organizations/workspaces`, which adds a new Workspace to an organization. On Google Cloud (Anthropic managed), the operation is reached at this address:

```
https://claude.googleapis.com/v1/projects/$ANTHROPIC_GOOGLE_CLOUD_PROJECT/locations/global/claudeOrganization/invoke/v1/organizations/workspaces
```

The shell variable `$ANTHROPIC_GOOGLE_CLOUD_PROJECT` stands for the Google Cloud project. The HTTP method is POST, and the request carries a JSON body in which `name`, a string of 1 to 255 characters, is the name of the Workspace.